# Timeline of an Outreach Sequence Under outreach-composer

A sequence is a series of emails sent to one prospect over a period of time. The outreach-composer skill, part of Anthropic's Small Business plugin, sets rules for Claude at each stage. The names below come from the skill's own examples.

**First message drafted.** The opening line names a fact about the prospect: "Saw you filed for the Kellogg Street building. Congratulations." The version to avoid reads, "I came across Ridgeline Property Group and was really impressed by the portfolio you've built." Everyone sends compliment openers, the skill's gotchas file says, so they mark the email as a mass send and nothing after them gets read. A fact shows that someone actually looked.

**Before anything is queued.** Claude lays out how many messages will go, to whom, over what period and from which address, then waits for a yes. In the example, that is 4 messages to Dana Whitfield over 21 days, from ray@okonkwomechanical.com. Consent is given per batch and per stage, so liking message one authorizes nothing later. The messages reach real customers and prospects under the owner's name and cannot be recalled.

**Follow-up due.** A note like "Just bumping this to the top of your inbox" converts poorly and costs goodwill, because it asks for attention while adding nothing. A follow-up must bring something new:

```
Subject: Re: Kellogg Street
Hi Dana — one thing I should've mentioned. Corwin & Bay went from 9 separate
contracts to 1 last year, came out 14% cheaper. Same setup as yours.
Thanks, Ray
```

The stated rule is "Every touch earns its place or it does not go."

**Prospect replies.** Any reply stops the sequence, and an out-of-office reply stops it until that notice expires. The thread is handed to the owner, because a follow-up that lands after an answer plainly signals automation.